"How Anthropic's marketing team uses Claude Cowork", an on-demand webinar from Anthropic, covers more than its three workflow demos (a morning briefing, a Google Ads search term audit, and a live reporting dashboard). Its list of what viewers will learn also includes practical answers on connectors, on scheduling, and on getting workflows like these running on the viewers' own accounts. Austin Lau and Emily Holman of Anthropic are the featured speakers.